MCP server declarations live on the agent in Claude Managed Agents, while the credentials arrive separately. With the MCP connector, credentials are injected at the session and are drawn from vaults. A vault supports creation and archiving, credentials can be added to it and rotated, and OAuth refresh is supported with a defined shape.